A single login for all connected clients is how Numbers Game serves an accounting firm with a long client list: the firm signs in with one Numbers Game login, and every client it connects is covered. Square locations are not merged under this arrangement, since each one is kept separate. The design belongs to Numbers Game – Square, the Claude marketplace plugin for booking clients' Square sales into QuickBooks Online or Xero.